**Where the API version goes on each cloud platform**

The API version `2026-10-21` reaches the Messages API (beta Create a Message) in one of two ways in the cloud curl samples. Microsoft Foundry, Claude Platform on AWS and the Anthropic-managed Google Cloud option send it as a hyphenated header, `anthropic-version: 2026-10-21`. Google Cloud (Google managed) omits that header and places the value in the request body under a key spelled with an underscore: `"anthropic_version": "2026-10-21"`.